**Three teams, one shared allowance**

At a telecom company, finance, IT, and learning-and-development each poll Claude adoption or cost numbers with their own key. Each script is tuned to send 40 calls a minute, and every team believes it is safely under the ceiling.

Together they are over it. The Claude Enterprise Analytics API applies its rate limit to the organization as a whole, not to each key. The default is 60 requests per minute, and it spans all endpoints in this API, so a cost report call and a user activity call draw on the same allowance. Three scripts at 40 add up to 120.

The teams can stagger their schedules, or route calls through one service that keeps the combined rate within 60 per minute. If the default is too low for the use case, the organization can ask its Anthropic account team about adjusting the limit.